**Uninterrupted work with a review step**

Tasks involving money, messages sent in your name, or important files call for staying close and reviewing what Claude does, or for considering "Manually approve," since no mode substitutes for your judgment. When you want speed along with pre-action review, which "Skip all approvals" doesn't offer, Claude Cowork provides Auto mode ("Automatically approve"). Its reach includes your existing connectors, plugins, Claude in Chrome, the built-in browser, and certain Cowork actions such as fetching websites. Connector tools you set to "Always allow" fall outside the review.